**Business check prompt, but we're a government agency. Click through it and sort things out afterward?**

Hold off on starting it. This situation can come up when a government agency applies from a software vendor's link for zero data retention or Enterprise Frontier Safeguards (in beta) in the Verification Portal, Anthropic's site for applying to programs. If the portal asks your agency for a business check, the first step is to ask your Anthropic account team or [contact Anthropic support](https://support.claude.com/en/articles/9015913-how-to-get-support). The order matters: that conversation comes before you begin the check.